Halfway through setup, a contractor building a tenant-maintenance bot for a property manager finds that her account can't edit federation rules. She wanted the deployment to obtain its own short-lived credentials instead of storing fixed ones.

That approach is programmatic access for MCP tunnels on Claude Platform, a research preview on the Claude API that connects private Model Context Protocol (MCP) servers to a workspace. It is the recommended method and is configured through Workload Identity Federation at tunnel creation. Three things are required:

- permission to manage federation rules, which she lacks
- a registered OIDC (OpenID Connect) issuer
- a federation rule carrying this scope:

```
workspace:manage_tunnels
```

She asks the client to grant the permission before she creates the tunnel. If that can't be arranged, the manual method with static credentials remains available.